**Payload shape for a user turn**

*Experienced with chat-style APIs, new to Claude Managed Agents. What exactly do I pass to speak to a running session from the Python SDK?*

You send an event. In Claude Managed Agents (beta), `client.beta.sessions.events.send` expects the session's ID followed by a list named `events`. A user turn is an entry marked `"type": "user.message"`, and its `content` is an array of blocks, with a text block written as `{"type": "text", "text": "..."}`:

```python
client.beta.sessions.events.send(
    session.id,
    events=[
        {
            "type": "user.message",
            "content": [
                {"type": "text", "text": "Write a script that sorts a list of names"},
            ],
        },
    ],
)
```

Notice that two `type` fields appear, one for the event and one for the block. Make this call after opening the session's event stream.